**Q: We've been told to get our Ruby app onto Claude API version `2026-10-21`. What does that mean for our gem?**

It means a major version upgrade of the `anthropic` gem. Across Anthropic's client SDKs, Ruby included, each major version sends a single API version by default. The default API version belongs to the SDK's major version, so updating within the same major version leaves that default as it is. The way to move to a new API version such as `2026-10-21` is to upgrade to a new major version of the SDK. If other services at your company use Anthropic's Python, TypeScript, C#, Go, Java, PHP, or Rust (beta) SDK, the same rule governs them.